A developmental biologist works with mouse tissue and suspects that the cutoffs and gene names in a standard cleanup may not suit his samples. The `qc_analysis.py` script in the single-cell-rna-qc skill, from Anthropic's Bio-Research plugin, can be tuned from the command line. `--mad-counts`, `--mad-genes` and `--mad-mt` set the MAD outlier thresholds for counts, genes and mitochondrial percentage (MT%). `--mt-threshold` sets a hard mitochondrial % cutoff, and `--min-cells` sets the gene filtering threshold. `--mt-pattern`, `--ribo-pattern` and `--hb-pattern` set the mitochondrial, ribosomal and hemoglobin gene name patterns for different species. `--output-dir` chooses the output directory. The pattern options concern him most, since mitochondrial gene prefixes vary by species: mt- for mouse and MT- for human. To see the current default values before changing any, he runs the script with `--help`.